**How can I tell whether a file someone uploaded to Claude was marked Confidential?**

*Our Office files get classified before people share them. Does any of that survive the upload?*

Often it does. Read the `purview_sensitivity_labels` field in Claude's Compliance API. It reports the Microsoft Purview Information Protection sensitivity labels (MIP labels, such as Confidential) that the file had at upload. Coverage is Word, Excel, PowerPoint, and PDF files that members upload to a chat or a project.

Check two conditions before you depend on it. The feature is in beta for Claude Enterprise organizations, and not every organization receives labels. Those on a HIPAA-ready Enterprise plan or with zero data retention are examples of organizations that don't get them.